An associate general counsel at a consumer electronics retailer receives a letter from a government agency asking about its business practices. Having run quick first analyses on other incoming letters, he looks for the equivalent here and cannot find one.

He hasn't missed it. In the litigation-legal plugin of Anthropic's anthropics/claude-for-legal repository, the README for the `inbound/` folder lists regulator inquiries as a *future skill*, with no command and no outputs given for them yet. Its workflow table names commands for only two types: `/litigation-legal:demand-received [path]` for a demand letter received and `/litigation-legal:subpoena-triage [path]` for a subpoena served.

Regulator inquiries still belong in `inbound/`, which holds correspondence arriving from outside, and the folder naming convention includes an example slug for one: `regulator-ftc-inquiry-2026-04`.